**Will my test suite catch a breaking change in Anthropic's Admin API responses?**

*We parse organization data loosely, with dictionary lookups and defaults. I figure an incompatible API version would return a 400 and fail the build, so upgrading the SDK should be safe.*

That assumption fails here. Newer SDK and `ant` CLI releases send API version `2026-10-21` by default, and on that version several Admin API and Claude Enterprise responses drop an old field without any error saying so. Loose parsing could therefore fall back to its defaults unnoticed. The affected responses are RBAC groups, group members and roles, rate limits, API keys, and two Claude Enterprise Analytics responses. Each has a replacement field, such as `role_ids` for `roles` or `scope` for `workspace_id`. Change the code to read the new fields, and have tests assert that they are present.